A real-estate listings site has one Go process doing two jobs with Claude: answering visitor questions and retagging thousands of old listings overnight. The overnight job floods the monitoring dashboard with records nobody reads, burying the visitor-facing calls that the team cares about.

Removing tracing from the whole process is unnecessary, because the Anthropic Go SDK can turn off OpenTelemetry for a single client. Creating that client with `option.WithoutOpenTelemetry()` does it:

```go
otel.SetTracerProvider(provider)

client := anthropic.NewClient()
quietClient := anthropic.NewClient(option.WithoutOpenTelemetry())
```

`provider` is the tracer provider, the OpenTelemetry object that creates spans (timed records of operations), and it is registered globally before the first traced call. The visitor questions go through `client` and stay traced. The overnight retagging goes through `quietClient`, which has the SDK's OpenTelemetry turned off.